**Which types do I use to set up multiagent orchestration for a Managed Agents agent on Amazon Bedrock?**

The configuration takes the form of a coordinator, with one type for what you send and another for what comes back. In the beta Claude Managed Agents API for Amazon Bedrock, the request type `BetaManagedAgentsBedrockMultiagentParams` is a `BetaManagedAgentsBedrockMultiagentCoordinatorParams`, which carries the multiagent orchestration configuration for an `agent`.

On the response side, `BetaManagedAgentsBedrockMultiagent` is a `BetaManagedAgentsBedrockMultiagentCoordinator`. That type is the resolved multiagent orchestration configuration as returned on an `agent`. You write the `Params` form in requests and read the form without the suffix from the agent.